**Letting Claude use your own function through the Messages API**

Connecting an application's own function, such as a weather lookup, to Claude takes an exchange across requests. First the application describes the function as a custom tool in the request's `tools` parameter. When Claude calls it, the response includes a block like this one:

```json
{
  "type": "tool_use",
  "id": "toolu_01A09q90qw90lq917835lq9",
  "name": "get_weather",
  "input": { "location": "San Francisco, CA" }
}
```

The application then returns the outcome in the following request, as a `tool_result` block. This flow belongs to the Messages API, and Managed Agents uses events instead.